"No list price is available for the model," says the 400 error that greets a developer adding a spending cap to an aquarium-supply product-comparison agent. The main agent's model has a public price, so the message seems wrong.

A Managed Agents session budget (beta) can track only consumption that the platform can price at public list rates. Creating a budgeted session is therefore rejected when any of these uses a model with no public list price:

- the session's agent
- any agent in the `predefined_agents` list of `subagents` or `workflows` (`predefinedAgents` in Java and PHP; `PredefinedAgents`, `Subagents` and `Workflows` in C# and Go)
- the advisor set in the agent's multiagent configuration

With the main agent cleared, the developer checks the listed helper agents and the advisor. The budgeted create stops failing this check once each of them uses a priced model.